Bringing an agent's transcript into Claude Code's main view, at the user's request, became possible for mods in version 2.1.300. The mod names the agent through `agentId`, and it later returns from that transcript by making the same call with nothing inside the object. Opening and returning are both handled by `$.ui.view`:

```js
$.ui.view({ agentId })
$.ui.view({})
```

The first line displays the transcript, and the second one goes back.